**Q: I have an old prototype on version 0.1.0 of the Anthropic C# SDK that modifies model objects after creating them. Is 0.2.0 a safe bump, and what do I gain?**

Expect to change that code. Version 0.2.0 of the Anthropic C# SDK, released on 2025-11-05, made models immutable and marked this as a breaking change. Here "models" means the SDK's data types, not Claude models.

In return, 0.2.0 added four features:

- support for a request timeout
- a response validation option
- support for option modification
- the ability to clear thinking in context management

Immutability was the single breaking change listed for the release, so begin with the places where your prototype mutates SDK model objects.